An SDK helper that fills in `is_error` on `tool_result` blocks conflicts with async tools in the Claude Messages API. Async tools use the block's `status` field, and the API returns a 400 for any block that has both `status` and `is_error`, including `is_error: false`. When a helper adds the field, skip the helper and construct the block directly, with `status` only:

```json
{
  "type": "tool_result",
  "tool_use_id": "<id of the tool_use block>",
  "status": "running",
  "content": "The test suite has started."
}
```